Before a meeting with the board, the chief technology officer of a small insurance software company needs to explain in under a minute how the company intends to keep its new AI agents safe. He wants a few rules that nontechnical directors can remember.

Anthropic's guide "Zero Trust for AI Agents" condenses Zero Trust for agents into one sentence with three actions: "Verify every agent action, grant minimum necessary permissions, contain damage when compromise occurs." The first concerns checking, and it applies to every action rather than a selection of them. The second concerns access, which is kept to the least the agent needs. The third concerns what happens after a failure, and it is worded as "when compromise occurs", so containment is planned for in advance. He can put verification, minimal permissions and containment on a single slide and attribute them to the guide.